**How much Claude Code asks while carrying out a plan**

While Claude Code works through the list items of an accepted plan, it may stop to ask at every step, it may accept file edits automatically, or it may run in auto mode. In that last case a background safety check screens most actions. The work begins after the user, satisfied with the plan, selects "approve". The setting that decides among these three behaviors is the permission mode.